**Q: A user asks my Claude assistant to switch tone deep into a huge cached chat. Don't instructions have to live in the system prompt?**

They don't, on models that support mid-conversation system messages. Such a message delivers new instructions inside `messages`, so the cached prefix ahead of it stays valid. Editing the system prompt invalidates the prompt cache for the conversation that follows it.

Anthropic measured both approaches on the Messages API with Claude Fable 5.1, Claude Opus 5.5, and Claude Sonnet 5.5, using a cached conversation of about 100,000 tokens. The system prompt edit cost about 25 to 50 times what the same text cost as a message: up to $1.26 USD against up to $0.026 USD. Check which models support mid-conversation system messages before relying on them.